Ines is arranging a weekend away for her parents' anniversary. Before choosing a room she wants to see what it looks like, what earlier guests thought, whether a morning meal is included, whether she can back out without a fee, and what the final bill will be.

The LetsFG plugin for Claude, listed in the Claude marketplace, covers each of those points for hotels. It shows photos, reviews, breakfast, free cancellation and the total the user pays. That last item matters to Ines because LetsFG states that the price it shows is the total paid, so the number she compares between hotels is meant to be the amount she is charged if she books.